**Pre-approving a whole MCP server and deferring its tools in TypeScript**

To let a TypeScript Claude Agent SDK agent use every tool on a remote MCP server, and discover them on demand once deferrable definitions fill 5% of context, combine three options: an `http` entry in `mcpServers` pointing at your server, the wildcard `mcp__enterprise-tools__*` in `allowedTools`, and `ENABLE_TOOL_SEARCH: "auto:5"` in `env`. Catch errors around `for await`, because an error result from a single-shot `query()` is followed by a throw.

```typescript
import { query } from "@anthropic-ai/claude-agent-sdk";

const prompt = "Find and run the appropriate database query";

try {
  for await (const message of query({
    prompt,
    options: {
      mcpServers: {
        "enterprise-tools": { type: "http", url: "https://tools.example.com/mcp" }
      },
      allowedTools: ["mcp__enterprise-tools__*"],
      env: { ...process.env, ENABLE_TOOL_SEARCH: "auto:5" }
    }
  })) {
    if (message.type === "result" && message.subtype === "success") {
      console.log(message.result);
    }
  }
} catch (error) {
  console.log(`Session ended with an error: ${error}`);
}
```